**`result` and `structured_output` on a `ResultMessage`**

The `result` field belongs to `ResultMessage`, the Claude Agent SDK message that closes a run. In the output of the Claude Cookbook notebook "Hosting your agent" (May 22, 2026, Python SDK), it repeated the full text of the agent's final answer. The neighboring `structured_output` field was `null`, and the reply in that run was plain text. Shortened, the two fields read:

```
"result": "Sure! Here's a summary of our conversation so far: ...", "structured_output": null
```